Three months or less of original maturity is the limit for treating an investment as a cash equivalent on a cash flow statement, provided the investment is also short-term and highly liquid. That limit is stated for ASC 230 / IAS 7 purposes in the GAAP presentation notes of Anthropic's `financial-statements` skill, which ships in the finance plugin of the knowledge-work-plugins repository on GitHub.